Mouse wheel scrolling can be bound in Claude Code like a key, under the names `wheelup` and `wheeldown`. Navigation keys have lowercase words of their own: the arrows are `left`, `right`, `up` and `down`, paging is `pageup` and `pagedown`, and Home and End are `home` and `end`. The two deletion keys are written `backspace` and `delete`, the space bar is `space`, and Tab is `tab`. Two keys accept an alternative spelling in the keybindings file: Enter is `enter` or `return`, and Escape is `escape` or `esc`.